**`claude plugin eval`**

`claude plugin eval` is a command in Claude Code, Anthropic's command-line coding tool. It compares the output produced with a plugin against what Claude produces without it, and it does so for the whole plugin. Developers can use it to test a plugin's behavior before submitting to the Claude plugin directory. It serves a different purpose from `claude plugin validate`, which only checks that a plugin's files are well-formed by catching syntax and schema errors.